`with-network-secrets` is a command prefix for the setup script of a Claude Code cloud environment, the Bash script that runs before Claude Code launches in a new cloud session. After you add a network secret for a host, a prefixed command that honors `HTTPS_PROXY`, such as `npm` or `curl`, gets that secret on its HTTPS requests to the host. Certain hosts never receive a secret; `registry.npmjs.org` is one.

```bash
with-network-secrets npm install -g @example/cli --registry https://npm.example.com
```

Warning: the prefixed command and anything it launches, including a package's install scripts, can make requests using any network secret in the environment and the session's GitHub access.